Claude Duet is Anthropic's proactive agent for work, and it has its own computer and browser in the cloud. Because of that, it can keep working while the user is away. Communication happens in one ongoing conversation, in which the user messages Claude Duet as they would a teammate. The user can also hand it objectives instead of straightforward tasks.